**Q: Is there a separate admin client class in Anthropic's Python SDK? I went looking for something like an AdminClient and came up empty.**

No separate class is involved. The Admin API, which manages an organization's members, workspaces, invites and API keys, uses the ordinary `anthropic.Anthropic()` client, and its endpoints sit under `client.organization`. Put your Admin API key in the `ANTHROPIC_API_KEY` environment variable and the default client reads it from there. A Console Admin API key starts with `sk-ant-admin...`, and only organization members with the admin role can provision one.

```python
client = anthropic.Anthropic()

organization = client.organization.retrieve()

print(f"id: {organization.id}")
print(f"name: {organization.name}")
```

That call returns the organization your credential belongs to, including its `id` and `name`.